In Claude Code plan mode, where Claude reads the codebase without editing it, Claude Academy's AI-native SDLC playbook has the engineer supply two artifacts, `intent.md` and `spec.md`, and request an implementation plan. The plan must name three things:

- the files that change
- the order of the work
- the tests that prove it